**Skills repository versus console upload in Claude Tag**

A skills repository, a git repository holding an organization's Claude Tag skills, offers three things that justify its setup. Claude can propose changes to it. Every change passes through version control and code review. The same skills can also be attached to multiple bundles, the groupings of repositories and plugins under **Claude's access**, without being uploaded again. The repository is optional, because individual skills can be uploaded one at a time in the console.